A supervisor at a hotel booking line wants a dashboard button that acts on the recording of a live customer interaction, and a panel showing which devices an agent has. The developer building it opens the Zoom Contact Center API reference in the partner-built Zoom plugin's rest-api skill, in the anthropics/knowledge-work-plugins repository. Its Call Control tag holds exactly three operations:

```
PUT  /contact_center/engagements/{engagementId}/recording/{command}   engagementRecordingControl
POST /contact_center/users/{userId}/commands                          userControl
GET  /contact_center/users/{userId}/devices                           Listuserdevices
```

The recording button maps to the PUT call, which controls an engagement's recording. The device panel uses the GET call, which lists a user's devices. The third, a POST, performs command control of a user. All three paths sit under the base URL `https://api.zoom.us/v2`.